In a multiagent Claude Managed Agents session, a coordinator can open threads for subagents, and the session may have an advisor that gets consulted. An application that wants notice of either activity, without holding an SSE stream open, subscribes a webhook endpoint to `session.thread_created`. One type covers both cases, a freshly opened subagent thread and an advisor consultation. Subscribe before the activity happens, because events emitted earlier are not backfilled.